If Claude Code connects through a gateway whose HTTP headers rotate, you can have your own command produce those headers. The settings key for this is `customHeadersHelper`. An individual places it in the user file, `~/.claude/settings.json`, and an organization can deliver it through managed settings. Those two locations are the only ones allowed, so a project's `.claude/settings.json` or `.claude/settings.local.json` is the wrong place for it.